Nothing is sent until the user clicks send: that rule covers both email replies and calendar invites prepared by Claude in Outlook. To allow review, a reply appears as a draft in the compose pane, already carrying its recipients, subject and body. An invite is checked against attendee availability and then opens in Outlook's native event form. This review-first behavior belongs to Claude for Outlook, the add-in Anthropic announced in public beta.